**Q: I administer Claude Code for our engineering org and we already collect its OpenTelemetry data. Is there any signal showing where the managed settings came from?**

There is one. Claude Code 2.1.274, dated September 17, 2026, added an OpenTelemetry (OTel) event named `claude_code.managed_settings_resolved`. It reports the managed-settings sources and the state of the policy helper.

The event can carry more detail if you opt in. With `OTEL_LOG_MANAGED_SETTINGS=1` set, it also includes the settings in redacted form, along with digests:

```bash
export OTEL_LOG_MANAGED_SETTINGS=1
```

So the sources and policy helper state are the basic content of the event, while the redacted settings and digests depend on that variable. Since the event was introduced in 2.1.274, check installed versions with `claude --version` if it isn't appearing.